Subagents in the Claude for Financial Advisors plugin read content that comes from third parties: prospect statements, client emails, CRM notes and testimonials. The plugin's README says to treat that content as untrusted. This rule is written into each extracting agent, and also into two skills, `post-meeting` and `compliance`, because the input those skills receive in the main conversation is itself instruction-shaped.